**Q: Eval runs cost money. Which Claude model/effort cells actually deserve a repeat before I crown them cheapest-so-far?**

Repeat the ones that pass narrowly. In the tier × effort cost walk, the cheapest passing cell is the incumbent, and its cost c* decides what gets pruned. Promotion needs n >= 2 near the floor: if a cell is about to become the incumbent and its margin over the quality floor is inside the noise bar (the variation seen across baseline repeats), run it a second time before c* moves.

Single runs can swing widely. In one measured case, a winner that passed at 11 of 20 on one repeat later drew 6 of 20 on the identical configuration.